**Q: `check-mail` says `connection refused`. Earlier it was `i/o timeout`. Are these two separate problems? This is self-hosted Claude Managed Agents.**

They share one fix, along with a third message that contains `lookup`. For any of the three on a self-hosted Managed Agents server, check these items:

- `mail.host` names the right mail server.
- `mail.port` is the right port.
- Your server can reach that host and port directly.

The same text appears in the server log, so search it before you restart anything. Once you've corrected the setting or the route, restart the server. If you change the port along the way, avoid `465`, which raises its own settings error that is fixed by using `587`.